Sofia, an IT administrator at a design software firm, narrows the plugin marketplaces that staff may use in Claude Code to a short approved list. Soon several engineers notice that plugins they had saved as folders on their own machines, or committed to their projects, no longer load.

Those are skills-directory plugins: plugin folders in `~/.claude/skills/` or a project's `.claude/skills/`. Claude Code skips them when managed settings contain a `strictKnownMarketplaces` allowlist without this entry:

```json
{ "source": "skills-dir" }
```

It also skips them when a `blockedMarketplaces` list includes that entry. The same line therefore has opposite effects depending on the list: missing from the allowlist or present in the blocklist, it stops these plugins.

If Sofia wants the folders to load, she adds the entry to `strictKnownMarketplaces` and keeps it out of `blockedMarketplaces`. A lock set by `strictPluginOnlyCustomization` would still skip them.